**The five `_supported` fields of a model entry**

`fast_supported`, `inference_geo_supported`, `forced_tool_choice_supported`, `system_message_supported` and `effort_supported` are the capability fields of a `models.settings` entry on a self-hosted Claude Managed Agents server. In order, they state whether the model accepts `speed: "fast"`, `inference_geo`, a request that forces it to call one tool, `system.message` events in its sessions, and an effort level. One carries a precondition: set `system_message_supported` to `true` only after confirming that the inference provider accepts a message with the `system` role on that model.